Your Anthropic account team confirms that zero data retention (ZDR) access is on for three platforms: Amazon Bedrock, Microsoft Foundry, and Claude Models on Google Cloud (Google managed). On the Claude API, Claude Platform on AWS, and Claude Models on Google Cloud (Anthropic managed), your company does the verification by confirming the retention settings and sending a test request. Either way, the check happens before traffic from eligible end customers (your company's customers) is moved.